A finding in user research is an interpretation, and a verbatim interview quote is only the evidence behind it. The quotes worth keeping are vivid and specific, and each one is credited to a kind of participant, such as "Enterprise admin, 200-person team", in place of a first name like "Sarah". This handling of direct quotes is set out in Anthropic's synthesize-research skill, one of the skills in the product-management plugin of the anthropics/knowledge-work-plugins repository.